**Q: I made my benchmark harder by phrasing the questions as riddles. Scores dropped a lot. That means it's a better test, right?**

Lower scores don't show that. The Phase 1 audit checklist (`references/audit.md`) of the eval-audit-and-sweep skill, part of Anthropic's "Picking the Right Model" workshop in the cwc-workshops repository, says difficulty should come from the problem, not the prompt. It has Claude check whether hard-looking tasks are really just worded obscurely. When the underlying problem turns out to be easy once decoded, the score measures prompt-deciphering instead of the skill you meant to test. Where difficulty lives mostly in the phrasing, Claude is told to suggest a rewrite that states the problem plainly and lets the problem itself be hard.